**Say we change our minds and want to cut Anthropic off from our Enterprise Frontier Safeguards bucket. Can we do that, and will anything break?**

You can remove Anthropic's access to a customer-owned bucket (one in your own cloud account) on either Amazon S3 or Google Cloud Storage. Follow the "Stop using your bucket" steps for your storage provider, and do them in order. Something can break: Enterprise Frontier Safeguards (EFS, in beta) requires your bucket for Sealed Safety Data, the prompts, responses, and model reasoning encrypted in Anthropic's format. For that data, requests in the affected workspace may be refused after you remove access, until access is restored.